**`categories.find()` on `mcp_instructions` (TypeScript Agent SDK)**

Matching `id` against `"mcp_instructions"` in the `categories` array of `getContextUsage()` returns the row that counts tokens for MCP server instructions, the usage notes connected servers supply. In this TypeScript Agent SDK sample, `q` is the Query object that `query()` returned:

```typescript
const usage = await q.getContextUsage();
const row = usage.categories.find((c) => c.id === "mcp_instructions");
```

`row` is `undefined` if no connected server supplies instructions, so check it before reading `row.tokens`. The `id` field needs Agent SDK v0.3.304 or later.